Immutable versions are how Claude Managed Agents (beta) records changes to an agent, the persisted config that sessions reference. Each update that actually changes the agent produces a new version, and existing versions are never altered. A session pins to a version at the time it is created and keeps it. Updates made to the agent afterward, through `POST /v1/agents/{id}`, therefore leave sessions that are already running unaffected.